To make sure developers who sign in to Claude Code with claude.ai use the company's organization, an administrator deploys a managed setting for login organization enforcement. It covers the Agent SDK, the VS Code extension, and the terminal (terminal only in versions earlier than v2.1.212). Gateway sign-in skips the check, and the setting is not dependable for tying Claude Console logins to an organization. The key is `forceLoginOrgUUID`.